**How to begin a quote-build run in Claude for Manufacturing**

The `quote-build` skill in the Claude for Manufacturing plugin prices make-to-order jobs. It tells Claude to prepare a run as follows.

**1. Locate the plant setup.** Claude stays in the task's own folder and never uses `cd` to enter the plugin. From there it runs the shared script:

```
python3 -I <this skill's folder>/../../shared/scripts/plant_setup.py find
```

Claude then does the script's `setup_page_first` step, reads the plant profile at `profile_path`, and reads any rate at `rates_path`.

**2. Collect what the plugin's other skills have produced.**

- The intake form comes from `customer-inquiry-intake`.
- The consolidated dataset, including `routings` and `operation_actuals`, comes from `data-consolidate`.
- A geometry estimate for each line comes from step 7 of `rfq-to-quote`, or the estimator types it.
- An awarded supplier bid for an outside process comes from `supplier-quote-request`, together with its selection record. This input applies when the quote itself started the sourcing event.

**3. Load the intake form and sort the lines.** Any line item that lacks a quantity or a material is skipped. Claude quotes the remaining lines and lists which ones are blocked and why, so one incomplete item does not stop the whole quote.

**4. Find comparables.** A comparable is a prior job similar enough to inform the new price. For each one, Claude shows two things: what made the earlier job comparable, and how the new job differs from it.